**Finding the groups in a Claude Enterprise tenant**

To see which RBAC (role-based access control) Groups exist in a Claude Enterprise tenant, send a `GET` request to the collection path below. When the ID of a group is already known, appending it to that path returns just that group.

```http
GET /v1/organizations/rbac_groups
GET /v1/organizations/rbac_groups/{rbac_group_id}
```

In the Claude API's beta reference, the listing call is named List RBAC Groups and the lookup by ID is named Get RBAC Group.